**Q: I noticed Claude Code on Windows starts my PowerShell commands through `cmd.exe`. Why does it do that, and can I make it run them directly?**

That `cmd.exe` launcher is the default for Claude Code's PowerShell tool on Windows. Its purpose is to let a PowerShell command that is running in the background carry over to the session's next process, for instance when you background the session. To start PowerShell tool commands directly, set `CLAUDE_CODE_DISABLE_WINDOWS_SHELL_LAUNCHER` to `1`, which requires Claude Code v2.1.269 or later:

```powershell
$env:CLAUDE_CODE_DISABLE_WINDOWS_SHELL_LAUNCHER = "1"
claude
```

You give up the carry-over when you do this: a backgrounded PowerShell command stops once the session's process exits. Bash commands behave the same with or without the variable.